# How to change instructions or effort partway through a Claude Fable 5.2 conversation

Long conversations with Claude Fable 5.2 on the Claude API often need adjusting while they run. The method depends on whether the instructions or the effort level must change.

## Changing instructions

Leave the existing conversation as it is. Editing `system`, `tools`, or an earlier message and then resuming can make the request fail the prefix check, which Claude Fable 5.2 answers with a 400 error. Two routes deliver new instructions without such edits:

- Write them into the newest turn.
- Append a system message to the conversation. This route depends on mid-conversation system messages being available where you run the model.

## Changing effort

Effort is the level that controls how much Claude Fable 5.2 thinks, how many tool calls it makes, how long turns take, and how many tokens they use. One workflow can combine levels, for example `medium` for planning and iterating and a higher level for the long, unattended part.

1. Check whether your platform offers per-message effort, which is in beta.
2. If it does, send the `mid-conversation-output-config-2026-07-01` header and use per-message effort to set the new level. The prompt cache is kept.
3. Remember that the new level persists. It holds until a later change replaces it, so returning to the earlier level takes another change.
4. If per-message effort isn't available, put a new top-level `effort` value on the next request. This fallback can invalidate the cached messages.